**Q: If I only want my books reconciled and the problems flagged, the close-month skill in Anthropic's small-business plugin is still the right one, isn't it?**

No. An owner who wants only the reconciliation and its flags, with no forecast refresh and no distribution of the close packet, is routed directly to the `month-end-prep` skill. Close-month is the longer chain that reconciles, refreshes the cash forecast, and then publishes the packet. Its triggers are "close the month," "month-end," "close the books," "reconcile," and "send the close packet to my accountant." It also triggers when an owner asks why revenue or margin moved last month. Since "reconcile" is on that list, the routing depends on whether the owner wants the forecast and the packet as well.